Claude Opus became the default for enterprise users of Magnific's main agents in July 2026. Magnific, an AI creative platform, made the change for two reasons reported in Anthropic's case study. Claude Opus led on complex creative tasks in Magnific's blind human evaluations, and in production it called tools more reliably and held closer to the creative briefs it was given.